A Claude Code transcript can disappear from `~/.claude/projects/` when Claude Desktop on third-party (3P) deletes a Code session, because the app and the terminal share one file. The transcript survives in some cases, for example while Claude Code is running that conversation, or if it wrote to the file within the last `codeSessionRetentionDays` days. The sharing applies to terminal sessions that the user resumed in **Code** or brought in with **Help > Troubleshooting > Import Claude Code CLI Sessions…**.